**Q: Any published numbers on Fifth Dimension's use of Claude Code?**

Yes. Anthropic's October 27, 2026 article on Claude Code costs and ROI on Google Cloud reported that Fifth Dimension's engineers universally used Claude Code on Google Cloud. Together they were writing over 300,000 lines of code a month, with a 98% acceptance rate. The line count is a combined figure for the engineers as a group, not a per-person number. Anthropic listed Fifth Dimension among its examples of measurable impact that Claude on Google Cloud customers had achieved with Claude Code.